**Q: We run Claude through Microsoft Foundry and want cache bypass for web fetch. What decides whether we can have it?**

Where your deployment is hosted decides it. Microsoft Foundry deployments hosted on Azure support only `web_fetch_20250910`, the basic version of the web fetch tool. On those deployments there is no cache bypass, no response inclusion and no dynamic filtering (Claude running code to filter fetched content before it enters the context window).

Foundry deployments hosted on Anthropic support every version, including `web_fetch_20260309`, which offers dynamic filtering and cache bypass, and the latest, `web_fetch_20260318`, which adds response inclusion control. For an Azure-hosted deployment, the Python tool definition is:

```python
tools=[{"type": "web_fetch_20250910", "name": "web_fetch"}]
```